Over a busy harvest, a vineyard's field-notes agent held 240 conversations with picking crews. Its developer hopes to hand all of them to Claude in one call, along with the agent's saved notes, and get lessons back right away.

Dreams in Claude Managed Agents fit the goal, with two adjustments. First, a dream is an asynchronous job, so the result arrives later rather than in the reply. Second, it takes two inputs, and one has a cap:

- a pre-existing memory store (the notes the agent wrote while working), which Claude verifies, deduplicates and reorganizes
- 1 to 100 sessions, whose past transcripts Claude mines for patterns and insights to fold into the output

All 240 sessions will not fit in a single dream, so the developer chooses at most 100 for it. Dreams are in research preview on the Claude API and require requesting access.